Tagging Claude in a Slack channel does not lend it your account. When Claude Tag posts in the channel it does so as the Claude app, when it does code work it goes through the Claude GitHub App, and when it touches any other connected tool, such as an issue tracker, it uses an account whose credential sits in a connector. These identities belong to Claude rather than to the requester and are its service credentials.